**Quick one: we have Legacy ZDR, and our self-hosted Claude Managed Agents server calls the Claude API directly today. Does anything change if we route through a model gateway?**

It can. With direct calls, your legacy zero data retention (Legacy ZDR) arrangement covers the server's Claude API calls the same way it covers your other Messages API calls. The exception is that some models have their own data retention requirement, which applies wherever they're offered.

Behind a model gateway, the terms depend on the provider that the gateway sends the calls to. If it forwards them to Amazon Bedrock, for example, your organization's agreement with that cloud provider applies, including its data retention terms. Check the gateway's destination to learn which terms apply.